**The old CA fingerprint in an MCP tunnel domain or ID correction**

The old certificate authority (CA) fingerprint is a value to record when a Claude Enterprise MCP tunnel correction forces a CA replacement. This happens on installs with a setup-issued server certificate if an Owner finds the install's fingerprint revoked under **Certificates** on the correct tunnel; in that case, replace the CA that setup created right away. Use the recorded fingerprint later to compare CA fingerprints and to revoke credentials on the wrong tunnel, if one is involved. Research preview tunnels need release 3.0.0 or later.